The `### Systems` section of the plant profile is where the Claude for Manufacturing `onboarding` skill records the user's answers about what software the plant runs. Each entry holds the system's name and one of four values:

- `live (supported)`
- `live (custom)`
- `file`
- `none`

Claude is told to record every answer from the Systems step of the interview this way.